**Why the app doesn't know the real limit**

Priya handles IT support at an architecture firm that runs Claude Desktop through an LLM gateway. A colleague asks why the app seems unaware of how much text their provider's model can really hold.

Through a gateway, a Claude Desktop session can't read the model's real context window from the provider. It assumes a window from two inputs: the model ID and the entry that the user picked in the model picker.

Priya should therefore check both. The **1M context window** entry leads to a 1M-token assumption for any model ID. On a standard entry, the session assumes 1M tokens for a model that it recognizes as natively 1M, and 200K for other IDs without `behavesAs`. Claude Desktop versions earlier than 2.19675.0 assume 200K tokens on the standard entry for every model.